**Q: Same member shows up many times in my Claude Enterprise cost results now. It used to be one row each. Bug?**

Check whether you added `time_bucket_width`. On the Usage and Cost Analytics API cost endpoint with `group_by=["actor"]`, that parameter changes the shape of the results. Leave it out, as in a month-to-date query, and you get one row for each member, ordered highest spend first by default. Set `time_bucket_width="1d"` and each member gets one row for each day with usage, with the row's `starting_at` telling you which day it covers. Use the first form to rank spenders and the second to study trends. To total a daily series, group the rows by `group.actor.user_id`, and go through every page so that each member's series is complete.